**We're evaluating Pinecone for a retrieval setup. I believe the Claude Cookbooks have an example for it. Is that right, and is there anything on embeddings?**

Yes on both counts. The Third-Party Integrations category of the Claude Cookbooks (anthropics/claude-cookbooks on GitHub) covers retrieval augmented generation, which supplements Claude's knowledge with external data sources. Two kinds of data source are listed there: vector databases, with Pinecone as the example, and web pages. For embeddings, the same category includes a guide to creating embeddings with Voyage AI. Between these, you can study a Pinecone retrieval example, a web page example and the Voyage AI embeddings guide under one heading.